**Q: What categories does TRES plugin feedback get sorted into?**

The `tres-request-skill-update` skill, which handles feedback in the TRES Finance plugin for Claude Code, uses seven categories:

- Bug report
- Feature request
- Improvement
- New skill idea
- MCP / data issue
- Positive feedback
- General feedback

New skill idea is for a proposal for an entirely new skill, and Positive feedback is for something that works well and that the user wants the team to know about. General feedback catches anything else, such as workflow friction, confusion, documentation or onboarding.